# Collections in the Claude Platform's Skills API

The Skills API reference on the Claude platform (platform.claude.com) arranges its endpoints on two levels. Skill-level endpoints, which deal with skills themselves, sit under the path `/v1/skills`. Version-level endpoints, which deal with the versions of a skill, sit under `/v1/skills/{skill_id}/versions`. The second path begins with the first and adds the placeholder `{skill_id}`, so every version-level call names a skill in its path.

Each of these two base paths is shared by a pair of operations, and the HTTP method tells them apart. On `/v1/skills`, a **POST** request is Create Skill and a **GET** request is List Skills.

```http
POST /v1/skills
GET /v1/skills
```

One level down, the pattern repeats. A **POST** to `/v1/skills/{skill_id}/versions` is Create Skill Version, while a **GET** to that same path is List Skill Versions.

```http
POST /v1/skills/{skill_id}/versions
GET /v1/skills/{skill_id}/versions
```

The four calls can therefore be worked out from two questions. The first is whether the request concerns skills or the versions of one skill, which decides the path. The second is whether the request creates something or lists what exists, which decides between POST and GET. Create Skill and List Skills have no placeholder in their path at all. Create Skill Version and List Skill Versions each have exactly one, `{skill_id}`, and neither includes a version value in the path.